**A permitted fallback model that my account can't call**

*The model I want as a backup is permitted for my Claude model, but we have no access to it. Is it still fine in `fallbacks`?*

No. On Claude Platform, a model that you can't access counts as not permitted.

That matters in the two places where a permitted fallback model is required: each entry of a `fallbacks` list, and a retry that redeems fallback credit with a credit token. A retry that carries no token is outside the rule and can go to any model.

When you pick replacements, compare every entry with the permitted models of the model that you originally requested. The entry before it in the list plays no part in the check.